Betty Woods, Scaled Success Lead for Global Programs at Miro, said her number one piece of advice for teams adopting Claude Cowork is to nominate a few champions to lead the charge. Champions, as she described them to Anthropic, are dedicated people within the team who do three things. They stay on top of updates, filter down what the team actually needs to know, and act as a first line of defense for questions.